**Where a hook finds Code Mode output**

A hook that needs to see the JavaScript Claude ran, what it returned, and which tools it used gets all of that in one object. In Claude Code's experimental Code Mode, a `PostToolUse` hook matching the `REPL` tool receives fields such as these:

```json
{
  "code": "(await $`cat notes.txt`.text())",
  "result": "deploy token: abc123",
  "stdout": "",
  "stderr": "",
  "toolsUsed": ["Bash"]
}
```

The script is in `code`, its return value in `result`, the two output streams in `stdout` and `stderr`, and the tool names in `toolsUsed`. The object to read is `tool_response`.